**Q: I'm making a Claude Code plugin that security-checks every file write. My understanding is that plugin-dev lets me try the hooks out before I deploy. Correct?**

Correct. The plugin-dev README describes this as its validation-plugin use case, in three steps. First, ask "Create hooks that validate all file writes for security", and the hook-development skill helps with examples. Second, test the hooks before deploying with two scripts from that skill:

```bash
./validate-hook-schema.sh hooks/hooks.json
./test-hook.sh my-hook.sh test-input.json
```

The first script validates the structure of `hooks.json`, and the second tests a hook with sample input. Third, ask "Organize my hooks and configuration files", and the plugin-structure skill shows best practices for arranging them.